How long does cached prompt content last if the request says nothing about duration? For Claude API prompt caching the answer is 5 minutes. A block marked only with `type: "ephemeral"`, as in this TypeScript line, receives that lifetime:

```typescript
cache_control: { type: "ephemeral" }
```

A longer lifetime of one hour has to be requested explicitly by adding `ttl: "1h"`. The 5-minute figure is the default TTL, or time-to-live.